A site reliability engineer named Tobias wrote a script to inventory where his company's Claude telemetry is exported. The script always comes back with exactly 20 entries, although a colleague insists the organization has more than that.

Twenty is the default page size of the Claude API's List Telemetry Destinations endpoint, `GET /v1/organizations/telemetry_destinations`. The optional `limit` query parameter controls how many destinations one page holds. It is an int32 number, and the accepted range runs from 1 to 1,000. Tobias can ask for a bigger page:

```bash
curl "https://api.anthropic.com/v1/organizations/telemetry_destinations?limit=1000" \
    -H 'anthropic-version: 2026-10-21' \
    -H "Authorization: Bearer $ANTHROPIC_API_KEY"
```

Since 1,000 is the ceiling, any destinations beyond that come on later pages, fetched by passing the response's `next_page` cursor as `page`.